`CMA_MAIL__PASSWORD` is the single `mail` value that doesn't trigger the required-settings rule of a self-hosted Claude Managed Agents server. That rule keeps the server from starting without `mail.host`, `mail.from` and `mail.recipients` once another `mail` setting, such as `mail.port` or `mail.username`, is set. The exemption covers this rule only. A separate rule pairs the password with `mail.username`: with just one of the two the server can't send email, and in some cases it also doesn't start.